Linking for billing in Claude Platform OAuth (beta) involves an account with Anthropic on both sides. One belongs to your company, which builds the product. The other belongs to the customer that links for billing, and every such customer has its own. Both kinds of organization account go by the same name, Claude organization, so "your organization" and "the customer's organization" refer to different accounts of one type.